A project that stays private to its creator, with no sharing among other organization members, is what a Team or Enterprise user gets from the public beta of the new version of Claude projects. Inside it, Claude starts a thread for each piece of work, and the same project instructions apply to every one. Project memory is loaded at the start for cloud threads. The place that holds the files is called Context.